Marcus maintains a small Model Context Protocol (MCP) server in his spare time. He has moved to a new email address, and he is tempted to leave the old contact details wherever he once entered them.

For the official MCP Registry, which is currently in preview, the Terms of Service do not allow that. Users may be required to provide information such as identification or contact details, either during registration or in connection with using the Registry or the MCP servers in it. Whatever they give must be accurate and up to date, and they agree to inform the Registry's operators promptly of any updates. If Marcus supplied the old address, he has to report the new one.

The same clause tells him that his use of the Registry may be monitored to ensure quality and verify compliance with the terms.